**Q: Our wrapper treats HTTP 200 from the Claude API as "schema matched." Safe assumption?**

No. On models later than Claude 5.5, a structured outputs response that misses its schema can end with `schema_enforcement_failed`, and that stop reason normally isn't an error: the status is still 200. Read `stop_reason` instead. If you stream, the value arrives in the `message_delta` event. The `stop_details` field won't help, since it is `null` here (`None` in Python, `nil` in Ruby, `Optional.empty()` in Java). The result differs in four places: Amazon Bedrock, message threads, batch results, and OpenAI SDK compatibility. Amazon Bedrock, for example, returns a 400 error or ends the stream with an error, so those paths need their own handling.